Documents from in-house counsel can be compelled when a matter involves EU competition or state aid, according to Anthropic's privilege-log-review skill, part of the litigation-legal plugin in the claude-for-legal repository. The reason it gives is a CJEU holding that limits privilege to communications with independent external lawyers, which leaves in-house communications unprotected in EU competition proceedings, also referred to as DG COMP proceedings. The case behind that holding is *Akzo Nobel Chemicals v. Commission*, C-550/07 P.